"Convert to Artboards" is a button for React or plain HTML pages in a project moved from standalone Claude Design to Claude. Those pages run but can't be hand-edited in the Properties or Code panel. Someone who can edit the project clicks the button (some pages show "Convert to Slides" or "Convert to Doc") or, with no button, asks Claude in chat to rebuild the page as a new design. Claude makes a new artifact, leaving the page unchanged. This counts toward usage limits, and behavior such as sorting may not carry over, so try one page first. The button works best on a computer in Chrome, Edge or Claude Desktop.